Every Friday, a cautious developer at a veterinary clinic network wants to "refresh" the connection behind the appointment assistant by rerunning its installer step and clearing out certificates that look old. Nothing is broken, and the routine simply feels tidy.

That connection is an MCP tunnel in Claude Enterprise, and neither action is routine maintenance. Run setup, or revoke a certificate authority (CA), only when a documented step or fix sends you to do it. With no such step or fix in play, the Friday habit should be dropped.

When a repair does call for the tunnel's page, an Owner opens it. Both the Owner and Primary Owner roles count. In claude.ai, the path is **Organization settings > Tunnels**, at https://claude.ai/admin-settings/tunnels.